**Tracing everything one prompt caused in Cowork**

A single request from a Cowork user can fan out into several API calls and tool runs, which appear as many events at the OpenTelemetry collector. To see them together, filter on the identifier they share, a UUID v4 that belongs to that one prompt. The attribute holding it is `prompt.id`, part of Cowork monitoring for Team and Enterprise organizations.